Midway through a test run, a firmware-debugging agent's app unlocks write access and must tell Claude before the next step. On a Claude API model with preserved thinking that accepts system messages, editing the top-level `system` prompt can invalidate earlier thinking. The operator instruction goes in a `role: "system"` message, after the user message carrying the tool result:

```json
[
  {
    "role": "assistant",
    "content": [
      { "type": "thinking", "thinking": "", "signature": "..." },
      {
        "type": "tool_use",
        "id": "toolu_01",
        "name": "run_tests",
        "input": { "path": "tests/" }
      }
    ]
  },
  {
    "role": "user",
    "content": [
      { "type": "tool_result", "tool_use_id": "toolu_01", "content": "2 failed, 48 passed" }
    ]
  },
  { "role": "system", "content": "Plan mode is off. You can edit files." }
]
```

The thinking block stays, even with empty text. Breaking the placement rules gets a 400 error, and the message must remain unchanged afterward. It doesn't guarantee compliance, so limits belong in the code that runs the tools.